On a large refactor, a tech lead has Claude Code delegate pieces of the work to helper agents. She wants each helper's result reviewed at the moment it finishes.

Claude Code's SubagentStop hook fires whenever a subagent created via the Task tool finishes. It works like the Stop hook, which fires when the main agent finishes responding, and mirrors its configuration structure, but the subagent is what triggers it.

```json
{
  "hooks": {
    "SubagentStop": [
      {
        "hooks": [
          {
            "type": "prompt",
            "prompt": "Evaluate the subagent's output. Verify the task was completed correctly and the results meet quality standards. If the output is satisfactory, respond with 'accept'. If issues exist, respond with 'reject' and explain what needs to be fixed."
          }
        ]
      }
    ]
  }
}
```

This configuration validates subagent output against quality criteria. She could also use SubagentStop to trigger follow-up actions based on subagent results, or to log subagent activity for debugging or auditing.